**Q: TAMKO's inventory results with Claude: how much, and how?**

According to CEO David Humphreys, Claude helped TAMKO Building Products set smarter reorder points for raw materials than its ERP system could. That cut inventory by $2.5 million in a pilot group, and he said $5 to $6 million more was expected.

Maintenance parts were a separate effort, aimed at a problem TAMKO had tried to solve for more than 50 years. TAMKO's people analyzed 61,000 part numbers across every plant to find duplicates and items the company no longer needs. Humphreys also told Anthropic that non-programmers were building their own tools to move parts between plants and cancel orders TAMKO doesn't need. Inventory was the second of four business levers TAMKO chose for AI.